# How to build and launch the TypeScript MCP tutorial client

The Model Context Protocol (MCP) "Build an MCP client" tutorial produces a command-line chatbot in TypeScript that connects Claude to the tools of an MCP server. These steps take it from code to a first answer.

**1. Compile it.**

```bash
npm run build
```

**2. Give it the command that starts the server.** Everything after `build/index.js` is the server's start command and its arguments:

```bash
node build/index.js uv --directory /path/to/server run server.py # Python server
node build/index.js node /path/to/build/index.js # Node.js server
```

The `main()` function hands those arguments to `mcpClient.connectToServer(process.argv.slice(2))`. If you supply no command, so that `process.argv.length < 3`, it prints `Usage: node build/index.js <server_command> [args...]` and sets exit code 1.

**3. Watch the startup.** The client starts the server, connects to it, and lists the tools that the server offers.

**4. Supply the API key.** You can run steps 2 and 3 without `ANTHROPIC_API_KEY` to confirm the connection, because the client connects and lists tools either way. With no key, it then prints a message beginning "No ANTHROPIC_API_KEY found", suggests the command below, and exits before any chat begins:

```bash
export ANTHROPIC_API_KEY=your-api-key-here
```

**5. Chat.** With a key set, the client opens an interactive session in which you enter queries, see tool executions, and get responses from Claude.

**6. Let the first query finish.** The first response might take up to 30 seconds while the server initializes, Claude processes the query, and tools run. That delay is normal, so do not interrupt the process. Later responses are typically faster.